**The computer use toolset as the migration target on Claude Sonnet 5.6**

The computer use toolset is what Messages API code should use on Claude Sonnet 5.6 if it currently calls an earlier version of the computer use tool. That holds for all starting models, from Claude Sonnet 4 through Claude Sonnet 5.5 and for Claude Haiku 4.5 and 5.5. An equally universal step covers MCP servers: any server that the API rejects should be renamed.